Daniel, a solo in-house lawyer, has a privacy classification for a new feature in front of him and wonders what to do next. The use-case-triage skill in Anthropic's privacy-legal plugin (claude-for-legal repository) is written to close on that question. It tells Claude to end its output with a next-steps decision tree, a set of options defined in the `## Outputs` section of the plugin's CLAUDE.md. The five default branches are draft the X, escalate, get more facts, watch and wait, and something else. They are "a starting point, not a lock-in": Claude is told to customize the options to what the skill just produced, which in Daniel's case is the triage result for his feature. The skill leaves the choice among the branches with him: "The tree is the output; the lawyer picks."